**Q: My draft message to Anthropic says "MCP tunnel is down, logs attached." Anything missing before I hit send?**

Yes, one step and several details. When a fix for a Claude Enterprise MCP tunnel doesn't work, review your log lines before anything else, because logs can hold sensitive data. Then send your Anthropic account team:

- the tunnel ID and domain
- the time of the failure
- the output of `doctor`, the tunnel client's diagnostic command
- the reviewed log lines

On Helm, `doctor` runs like this, with `<pod>` replaced by your pod's name (and `mcp-tunnel` by your install name, if it differs):

```bash
kubectl -n mcp-tunnel exec <pod> -c tunnel-client -- \
  /tunnel-client doctor --config /etc/tunnel-client/config/tunnel-client-config.yaml
```